`input_examples` is a field that can be added to a tool definition in the Claude API to show Claude how to call that tool. The examples convey when optional parameters belong in a call, which formats to use, and how nested inputs are structured. Because it is a plain field on the normal `tools` entry, it requires neither a beta header nor the SDK's beta namespace.